**Sandboxed commands in Claude Code go through our proxy because we set `httpProxyPort` in managed settings. I assume that holds after we adopt the Enterprise Admin Console?**

That assumption is wrong for signed-in developers. Claude Code ignores `sandbox.network.httpProxyPort` and `sandbox.network.socksProxyPort` in the computer's managed settings, and the console can't set either one. Sandboxed commands therefore no longer pass through your proxy.

To restrict which hosts sandboxed commands reach, use **Allowed egress hosts** on the console's **Capabilities** page. Hosts in the computer's `sandbox.network.allowedDomains` and its `WebFetch(domain:…)` allow rules stay reachable too. On native Windows, or where the sandbox can't start, **Allowed egress hosts** doesn't limit Bash commands.